A new third-grade teacher sorted his class into three math groups in September, and the same children have stayed in the same groups ever since. A mentor asks him what would ever move a student from one group to another, and he has no answer.

Anthropic's `k12-lesson-differentiation` skill addresses this in its math reference. Rule R5 lists flexible-grouping language among the four elements every differentiated lesson must include, and it places that language in the teacher plan. Tier assignments are to be tied to evidence from this particular lesson and stated as explicitly revisable after the formative check, which is a tiered exit ticket or mid-lesson prompt. They are not static ability tracks.

A plan Claude writes under this rule gives him an answer for the mentor: the results of the lesson's formative check can change who works in which tier.